**Q: Can I try out my server's tools before building the .mcpb file?**

Yes, by running the server directly over stdio and poking it with the MCP inspector. The build-mcpb skill in the mcp-server-dev plugin uses this command for a Node server whose code is at `server/index.js`:

```bash
npx @modelcontextprotocol/inspector node server/index.js
```

This works without a bundle because MCPB is a packaging format for a local MCP server and its runtime. The server inside is a standard stdio MCP server with nothing MCPB-specific in its tool logic. In the skill's testing sequence, the inspector step comes before validating the manifest and packing the bundle.